Platform matters when picking a Claude Mythos model for an agent that should work while its tools run. `claude-mythos-5`, `claude-mythos-5-1` and `claude-mythos-5-2` are listed on Claude Models on Google Cloud (Anthropic managed) and the Claude API, but not on Claude Platform on AWS. All three platforms list `claude-haiku-5-5`, `claude-sonnet-5`, `claude-sonnet-5-5`, `claude-sonnet-5-6`, `claude-opus-4-8`, `claude-opus-5`, `claude-opus-5-5`, `claude-opus-5-6`, `claude-fable-5`, `claude-fable-5-1` and `claude-fable-5-2`. These are the models supported in beta by async tools in Claude Managed Agents.